**I truncate whatever the sandbox prints before the model sees it. Isn't that enough to stop data leaking in MCP code mode?**

Truncating output is not enough by itself to prevent exfiltration. In MCP programmatic tool calling (code mode), a script can take the result of one server's tool and pass it to a tool on another server, and that data never enters the model's context.

Treat tool results from one MCP server as untrusted input to any other. The host broker, which relays the sandbox's calls to the servers, should run brokered calls through the same input-review policy that it uses for direct tool calls. Keep validating and truncating console output, but as one control alongside that review.